**`claude-mythos-5-2` and `claude-fable-5-2` as universal advisors**

`claude-mythos-5-2` and `claude-fable-5-2` appear on the valid-advisor list of every supported executor in the Claude API's advisor tool (beta), and no other model does. The executor is the request's `model`, and the advisor is the `model` in the tool definition. When the executor is itself `claude-fable-5-2` or `claude-mythos-5-2`, these two are also the only permitted advisors. Naming anything else returns a 400, and that includes `claude-fable-5-1` and `claude-mythos-5-1`.